It is easy to assume that any tool Anthropic designed also runs on Anthropic's infrastructure, but on Claude Platform that assumption fails for some tools. Anthropic can define a tool's schema while leaving execution to the application, which must do the requested work and return a `tool_result` block with the outcome. Two tools that follow this pattern are `bash` and `text_editor`, and both count as client tools rather than server tools.